**`This conversation is already open in another running Claude session`**

`This conversation is already open in another running Claude session` appears in Claude Code when you try to open a stopped background session whose saved conversation is held by a different background session on the machine. Agent view (research preview) and `claude attach` both decline to open the stopped session in that state. Either use the background session that has the conversation, or stop that one and open the original session again.